Explaining software vulnerabilities and remediating them is one task that AI handles on a platform built for software development, deployment and security. The same platform offers AI features that generate code, support interactive chat and summarize planning. These capabilities belong to GitLab, which, as Anthropic's customer story reports, has integrated AI throughout its DevSecOps platform and uses Claude to drive AI-powered features.